Dr. Okafor, a dietitian preparing a review on probiotics, has been uploading her folder of saved PDFs to Claude one at a time. The summaries help, but she suspects that the important studies are the ones she never downloaded, and her uploads cannot reveal those.

What she is missing is the PubMed connection. In Claude Academy's workflow for planning a literature review, connecting PubMed to Claude is the required context. Once it is connected, Claude can search the full PubMed database and is no longer limited to papers she already has. She connects PubMed first, then states her research question and asks Claude to search PubMed for the most relevant papers. She can still upload individual papers as she reads them, and Claude organizes those findings as she goes.